While reviewing approval messages from Claude Code in her chat app, a DevOps engineer notices that an access token shows as `[REDACTED]`, yet a private-key block in a later message appears as plain text.

Both results match how permission relay masks credentials. Her bot is a Claude Code channel, an MCP server that forwards tool-approval prompts. Claude Code v2.1.234 or later replaces a recognizable provider credential token, such as an API key or a personal access token, with `[REDACTED]` in the request's `description` and `input_preview` fields. It doesn't mask a secret that lacks a recognizable prefix, or a secret that spans whitespace, such as a private-key block. Both kinds reach her server unmasked, and her server decides whether to display `input_preview`.

Channels are in research preview; Team and Enterprise organizations must enable them.